**Finance asked what the extra spend buys us. My Claude API latency slide has one row, the faster setup that costs more per task, and I couldn't answer. What did I get wrong?**

You led with the paid lever, the change that cuts the wait by adding cost. Shown alone, a faster and dearer configuration hides how much of the gain came from your other changes, which is a known failure mode in Claude API latency work.

Put two results side by side: the best at no more than today's cost, and the best within your cost limit. Give each its seconds, quality, cost per task and number of runs. The gap between the two is the answer finance wanted. If one configuration wins both categories, say that.